Local MCP servers that belong to plugins which an organization installs for everyone, or requires, began starting in Code sessions of third-party (3P) Claude Desktop deployments on 2027-01-05, with v20.24353.0. Holding them back takes `allowedPluginMcpServers` in addition, a setting that also restricts remote servers in Code sessions. The setting that stopped being enough for these servers, even with the value `false`, is `isLocalDevMcpEnabled`.